**Questions and answers on Anthropic's `claude-code` Dev Container Feature**

These answers concern the Dev Container Feature in anthropics/devcontainer-features that installs the Claude Code CLI globally in a development container.

*What happens if the container has no Node.js and the Node.js feature was not added?*
The `claude-code` feature can attempt to install Node.js itself. That attempt is best-effort. It works on five distribution families: Debian/Ubuntu, Alpine, Fedora, RHEL and CentOS.

*Which Node.js version does the automatic install use?*
It uses Node.js 18.x, which the feature's README describes as a compatible LTS (long-term support) version. This applies when the feature is auto-installing Node.js.

*Does the automatic install matter in a container with nvm?*
In a container where nvm is pre-installed, the feature can be added directly and it uses the Node.js installation already in place.

*Does the feature include anything for an editor?*
Yes, for VS Code. Its customizations list exactly one VS Code extension, whose identifier is `anthropic.claude-code`.

*Where should extra documentation for the feature go?*
It belongs in a `NOTES.md` file. The README at `src/claude-code/README.md` is an auto-generated file, produced from `devcontainer-feature.json`, and its closing note reads: "Add additional notes to a `NOTES.md`."